# Review notes: a rollout plan for Claude Cowork OpenTelemetry export

These comments review an admin's plan to export Claude Cowork events over OpenTelemetry on a Team or Enterprise plan. Content capture is the option, controlled by the `otlpContentCapture` device policy, that adds content to events.

**Plan: "We will leave the policy unset, so only metadata is sent."**
That is correct for current versions of Claude Desktop, where prompt text, Claude's responses, and tool inputs are off by default. Some older versions send content when the policy isn't set, and they change to metadata only once they update. On versions that support the policy, content can be switched off sooner by using the device management tool to set `otlpContentCapture` to an empty list, written as these two characters:

```
[]
```

**Plan: "With capture off, events hold nothing about users or their requests."**
This overstates it. User email addresses, the paths of connected folders, and API error messages are exported regardless of the setting. An API error message sometimes repeats part of the request behind it. If that matters to you, the collector is the place to filter or redact.

**Plan: "Later we will capture tool details with the same storage rules."**
Revisit those rules first. Capturing tool details exports file paths, command arguments, and other tool inputs in the `tool_input` and `tool_parameters` fields, which may hold sensitive values. Retention and access policies should account for them. Any captured content should also pass through a collector that meets the organization's policies for logging it.